**Who does what: the division of work with server-side tools on the Claude API**

With a user-defined tool, the application executes each call and sends the result back. Web search, web fetch and code execution follow a different pattern, because they run on Anthropic's infrastructure.

**Claude's share.** Web search lets Claude search the web, and web fetch lets it retrieve the content of a page. Claude issues the queries, performs the fetches and processes the results. On Claude 4.6 and later models, Fable and Mythos among them, web tools dated `_20260209` or later add dynamic filtering: Claude filters search results with code it writes and runs, so that the unfiltered material stays out of the context window.

**The application's share.** It includes the tool definitions in the request and then reads the response, where prose and tool activity are interleaved:

| Block type | What it tells the application |
| --- | --- |
| `text` | Claude's explanation |
| `server_tool_use` | The action Claude is carrying out |
| `bash_code_execution_tool_result` | Output of executed code |
| `code_execution_tool_result` | Output of executed code, possible when another tool lists code execution in `allowed_callers` |
| `text_editor_code_execution_tool_result` | The result of a file operation |

The fourth row matters to anyone using recent web search. From `web_search_20260209` onward, the search tool's `allowed_callers` includes code execution by default. A response to such a request can therefore contain `code_execution_tool_result` blocks, and the application's reader should have a branch for them.